Riders ask a bike-share app's support bot about unlocking, pricing and damage reports, and all three answers live in one help article. The developer has the article split into passages and needs the request shape that lets `claude-opus-5-6` point at an individual passage.

On the Claude Messages API, that shape is a `search_result` content block. It takes a `source` (URL or identifier), a `title`, and a `content` array with one text block per passage:

```json
{
  "type": "search_result",
  "source": "https://example.com/help/riding",
  "title": "Riding Guide",
  "content": [
    {"type": "text", "text": "Unlocking: Scan the code on the handlebar."},
    {"type": "text", "text": "Pricing: The first 30 minutes are included."},
    {"type": "text", "text": "Damage: Report problems from the ride screen."}
  ],
  "citations": {"enabled": true}
}
```

The block goes in a user message or a tool result; Managed Agents accepts it only in tool results, and its `agent.message` events don't include citations. Without `citations.enabled` set to `true`, citations stay off. All search results in one request must share that setting.